**Some of my leads are just "the right kind of business" and I know nothing else about them. Isn't it smarter to open warm anyway so it doesn't feel like a cold email?**

The outreach-composer skill in Anthropic's Small Business plugin says no. A hook is the specific reason a message fits one prospect. When no hook exists beyond category fit, the skill tells Claude to write a shorter, plainly cold message and to say that it is cold. Its reasoning is that a fake-warm opener is worse than an honest cold one, because it reads as a mail merge and destroys credibility in the first line.